**Q: We're raising the effort level on Claude Opus 5.6 to `max`. Do our conversation-summary calls need any changes, or is 16,000 output tokens still plenty?**

Raise the limit. For on-demand compaction on the Claude API (beta, header `compact-2026-09-04`), a request with `compaction: {"type": "summarize"}` spends its `max_tokens` on the entire call, and thinking that happens before the summary counts against it. If the call hits that ceiling, no summary comes back.

Claude Opus 5.6 produces long summaries, which is why 16,000 is the minimum `max_tokens` for that model. At the `xhigh` or `max` effort level, the minimum becomes 64,000, and you should stream the response as well. The field is spelled `maxTokens` in the Java and PHP SDKs and `MaxTokens` in C# and Go.